The beta namespace `client.beta.files` in earlier Anthropic SDK releases adds `files-api-2025-04-14` to Claude Files API requests by itself, even with no beta names passed. Staying on it sheds the header only on releases that no longer send it (for Python, from 1.2.0). Switching to the stable namespace is the documented migration step: `client.files`, written `client.Files` in C# and Go, `client.files()` in Java and Rust, and `$client->files` in PHP. In Python:

```python
client = anthropic.Anthropic()
files = client.files.list()
print(files)
```